Two assumptions vary by year and two are fixed per scenario in a standard layout for discounted cash flow inputs. Revenue growth and EBIT margin are entered five times, once for each of FY1 through FY5, while terminal growth and WACC (weighted average cost of capital) are entered once. The Bear, Base and Bull cases all repeat the same shape:

```csv
Revenue Growth (%),X%,X%,X%,X%,X%
EBIT Margin (%),X%,X%,X%,X%,X%
Terminal Growth,X%,,,,
WACC,X%,,,,
```

That layout is the assumption table template of the dcf-model skill in Anthropic's anthropics/financial-services GitHub repository.